During a late deployment, a site reliability engineer named Tunde watches Claude Code stop with `API Error: Repeated 529 Overloaded errors`. An hour earlier a colleague saw `Opus is experiencing high load`. Tunde wants to know whether to file these under login trouble, plan limits or something else.

The Claude Code error reference classes both as server errors. That group includes these messages:

- `API Error: 500 Internal server error`
- `API Error: Repeated 529 Overloaded errors`
- `API Error: No response from API`
- `Opus is experiencing high load`
- `Fable is experiencing high load`
- `Agent terminated early due to an API error`

For any of them, Tunde opens the Server errors part of the reference at code.claude.com/docs/en/errors to find the recovery steps. Usage limits and authentication are separate categories there, with their own messages.